A climbing-gym chain has used Claude in Slack for a year and is about to run Terraform against that setup for the first time. The developer expects the plan to show any values that would be lost.

It won't list them. For Claude Tag, a beta for Claude Enterprise organizations, the plan from the `anthropics/anthropic` provider only warns that the apply clears settings. On a first apply, an `anthropic_beta_claude_tag_slack_workspace` resource always clears whichever of `enabled`, `instructions`, `model`, `environment_id` and `guest_policy` the configuration omits. An `anthropic_beta_claude_tag_slack_channel` resource does so when the channel is already set up, as the gym's channels are.

Cleared values can't be recovered, so the developer should import each channel or workspace before applying, which makes it possible to see and keep the stored values. Adding `ignore_changes` is no substitute, since it has no effect on the first apply.